**I assumed that renaming a memory means deleting it and creating a new one at the new path. Is there a better way in the Claude API?**

Yes, a rename is a normal update. Call the beta Update a Memory endpoint, `POST /v1/memory_stores/{memory_store_id}/memories/{memory_id}`, and put the new path in the optional `path` body parameter:

```json
{"path": "/projects/launch-notes"}
```

The memory moves to that path and keeps its `id`, so you go on using the same `mem_...` value for later retrieve, update and delete calls. If the request omits `content`, the text is left as it was. The reverse also holds: when you omit `path`, the memory stays at its current path.